Four choices go to the user when a legal research tool yields thin coverage during a Privacy Impact Assessment: widen the query, switch to another research tool, turn to the web, or mark the point unverified and stop there. Choosing the web has a condition attached, because those results carry the tag `[web search — verify]` and should be confirmed against a primary source before reliance. Claude is also told to state how many results the tool returned. This menu is defined in pia-generation, a skill of the privacy-legal plugin in Anthropic's claude-for-legal repository.